An upgrade of self-hosted Claude Managed Agents can go wrong in two ways, and they call for different responses. When the upgrade itself fails, start with troubleshooting, because you might manage to finish it. When the upgrade has caused a problem that you have no way to fix, put the deployment back on the release that it ran previously. That return to the earlier release is called a rollback.